**First time retiring a Docker Compose host from a Claude Enterprise MCP tunnel. Where do its credentials live, and how do I wipe them?**

They're in the `data/` directory inside the install's deployment directory, which holds files such as `connect-token`, `tls.crt` and `tls.key`. Deleting it is the last removal step:

```bash
sudo rm -r /path/to/mcp-tunnel/data
```

Replace `/path/to/mcp-tunnel` with the real location and always give the full path, which protects other directories that are also named `data`. Run it for the departing install only. If this was the first host and you moved its certificate authority (CA) to an added host, verify that the CA is there before you delete anything.